An app that needs to process video frames itself, rather than let the SDK draw them, works with raw YUV420 data. The Zoom Video SDK for Windows covers three needs here: start receiving frames at a chosen resolution with `subscribe(resolution, delegate)`, stop receiving them with `unSubscribe(delegate)`, and check whether video is on with `getVideoStatus()`, whose return type is `ZoomVideoSDKVideoStatus`. The partner-built Zoom plugin in Anthropic's knowledge-work-plugins repository documents all three as methods of `IZoomVideoSDKRawDataPipe`.

```cpp
pipe->subscribe(resolution, delegate);
pipe->unSubscribe(delegate);
```